**Sorting exercise: does this EFS step talk to Google or to Anthropic?**

A platform setting up Enterprise Frontier Safeguards (EFS, beta, called Preview on Google Cloud) alternates between two providers. Sort each task, then read the answer.

**Let the EFS key service use a Cloud KMS key.** Google. One key may serve several regions, and each region gets two `gcloud kms keys add-iam-policy-binding` grants, `roles/cloudkms.cryptoKeyEncrypterDecrypter` and `roles/cloudkms.viewer`. The member is `serviceAccount:cmek-service@pinnacle-antfort-ar-us.iam.gserviceaccount.com`, with `ar-eu` or `ar-global` replacing `ar-us` for those regions.

**Obtain an `ekey_` ID.** Anthropic. The Python SDK method is `client.organization.external_keys.create`.

**Declare buckets and keys, or read their status.** Anthropic, through the beta methods `client.beta.organization.providers.google.projects.data_controls.update` and `.retrieve`. The key ID is supplied per region as `cmek={"type": "enabled", "external_key_ids": {"us": "ekey_011CZkZFr7KpXc4nMgSvQh3w"}}`. A platform that created no key skips the first two tasks and omits `cmek`, sending just the calling project's number and `storage`.

**Stop data retention and data sharing for a Claude model.** Google. The request goes to `https://HOST/v1beta1/projects/PROJECT_ID/locations/LOCATION/publishers/anthropic/models/MODEL:setPublisherModelConfig` with a bearer token from `gcloud auth print-access-token` and this body:

```json
{
  "publisherModelConfig": {
    "claudeFeatureConfig": {"advancedAiEnabled": false},
    "dataSharingEnabledProvider": "MODEL_PROVIDER_UNSPECIFIED"
  },
  "updateMask": "claudeFeatureConfig.advancedAiEnabled,dataSharingEnabledProvider"
}
```

It handles one model at a time, so send it for every project, model and endpoint that has either setting on; one valid pairing is `HOST` `aiplatform.us.rep.googleapis.com` with `LOCATION` `us`. Users of the Cyber Verification Program ask their Anthropic account team first.